**Glossary: the response values that describe a Claude API refusal**

**Refusal.** A request that Claude declined to answer. The Claude API delivers it as a successful call. A single request comes back with status 200, and a request inside a batch gets the result type `succeeded`. Neither raises an error.

**`stop_reason`.** The field that reveals a refusal, by holding the value `refusal`. It is the field to test for single responses and for batch results alike.

**`content`.** The array that holds Claude's output. If the refusal came before any output, the array is empty. Code that reads `content` first can therefore find nothing and have no error to explain it, so the `stop_reason` test goes first.

**`category` and `explanation`.** Two fields that describe a refusal. Some refusals map to no named category, and then both are `null`. Sending the request again leaves them `null`. An application should branch on `stop_reason` and display a message that it wrote itself.

**Fallback.** Retrying a refused request on another model. A refusal can still come back when fallback is set up, and the next two entries help explain why.

**`model`.** When every model declined, the response is the refusal from the last model tried, and this field names that model.

**`stop_details.recommended_model`.** Names a model when the fallback model was rate limited or overloaded and so couldn't run. Those two conditions are only some of the cases in which no fallback runs.